**Which tool events need action from a Managed Agents client?**

Not every tool event in a Claude Managed Agents stream calls for the same response. Some `agent.tool_use` and `agent.mcp_tool_use` events are held pending the client's verdict, and an `agent.custom_tool_use` event isn't by itself an instruction to execute. A single field answers both questions: `evaluated_permission`, read in Python as `event.evaluated_permission`. When it equals `"ask"` on one of the first two event types, the call is waiting for a decision. On a custom tool event, the client consults it before running anything.